A developmental biologist has confidently annotated part of his single-cell dataset and left the remaining cells blank. He wants the integration to use the annotations he has and needs to know where to put them and what to write for the rest.

scANVI is the semi-supervised integration model described in `scrna_integration.md`, a scvi-tools reference in Anthropic's bio-research plugin, and it accepts partial labels. Cell type labels belong in `adata.obs`, for example in a `cell_type` column, and unlabeled cells are marked "Unknown":

```python
print(adata.obs["cell_type"].value_counts())

adata.obs["cell_type_scanvi"] = adata.obs["cell_type"].copy()
# adata.obs.loc[unlabeled_mask, "cell_type_scanvi"] = "Unknown"
```

The first line prints how many cells carry each label. For partially labeled data, the reference copies the labels into `cell_type_scanvi`. The commented line shows how to assign "Unknown" to the cells picked out by `unlabeled_mask`.